**Is `sub` a global Claude user ID? I'd like to match people across our web product and our connector using it.**

It isn't global. When people sign in with Claude (a Beta Service), each OAuth app in the Claude Console gives a person its own `sub` identifier. The same person signing in through two of your apps shows up with two different values. If your web product uses one app and your connector uses another, matching on `sub` can leave that person with two accounts on your side. Use a single OAuth app for both the product and the connector's sign-up flow, so that the person has one identifier in both places.